Access bundles in Claude Tag that are attached to a Slack channel keep applying after that channel becomes a Slack Connect channel, meaning a channel shared with another organization. Anthropic stated this in the Claude changelog entry of October 14, 2026, which announced beta support for Claude Tag in Slack Connect channels. That support is off by default, and an Owner or Claude Tag admin can enable it.